**Case study: what customer discovery changed at HumanLayer**

**Starting position.** HumanLayer, a Y Combinator F24 company, was founded on an observation that Dexter Horthy made while building autonomous AI agents for SQL warehouses. Businesses would not comfortably hand an unsupervised AI application a sensitive operation like dropping a database table. The company's core insight followed: in any software the functions of greatest use often carry the greatest risk, particularly in non-deterministic systems built on large language models (LLMs).

**Finding.** Through Q1 2025 the team talked with dozens of engineering teams that were building agents. According to Horthy, each of them had rolled its own agent architecture. "We realized we couldn't just build a better API–we needed to help establish the patterns and principles that would let the ecosystem mature," he said.

**Response.** Horthy wrote the lessons down in a guide, "12-Factor Agents: Patterns of reliable LLM applications," released in April 2025. It synthesized what the team had learned from building production agent systems and highlighted best practices for the emergent discipline of context engineering. Anthropic's November 2025 profile of the company reported that the guide went viral.

**Next step.** The team then explored other product ideas and pivot angles. Already strong proponents of Claude models for coding, they built these experiments with Claude Code, Anthropic's agentic coding tool; Horthy said they "just wrote everything" with it. He added that they knew it was going to be a big deal when the Claude Agent SDK arrived with Opus 4 and Sonnet 4 and enabled headless agent execution.